**Our MCP server shipped a new tool, and open chats started returning 400s**

*We use Claude Sonnet 5.6. The error says "bound to a different conversation." Our own code didn't change.*

The server's update is a likely cause. When a thinking block goes back to the API, the system prompt, tools, and messages before it are checked for changes, and a change in an MCP server's tool list can fail that check. On Claude Sonnet 5.6, a failing Messages API request returns this 400 error by default.

One other indirect trigger is worth ruling out: leaving an empty thinking block out of the history can fail the check as well. If your storage layer filters blank blocks, keep them and send them back. Direct edits to earlier turns cause the same error.